**Q: New to Claude Cowork here. I want it to audit our existing UI patterns. How do I give it my files, and where does the result end up?**

Use a working folder. For a pattern consistency audit, where Claude finds existing surfaces that already solve a design problem, drag the files you'll use into one folder. Good candidates are a Figma export of the design system, screenshots of the surfaces you already know about, and the product sitemap. Then point Claude at that folder in Cowork's chat bar, for example `Design-system / Audits / inline-filter`. Claude reads from the folder and writes the finished audit back to the same place.